The brief from a furniture-maker's office manager is one sentence long: "a helper that can do whatever we throw at it." The contractor building it in Java wonders whether such a loose brief calls for internet access.

It does not. Claude Managed Agents has two web tools in its agent toolset, `web_fetch` and `web_search`, and Anthropic's minimal Java example disables both:

```java
.addConfig(BetaManagedAgentsWebFetchToolConfigParams.builder().enabled(false).build())
.addConfig(BetaManagedAgentsWebSearchToolConfigParams.builder().enabled(false).build())
```

These lines sit on the `BetaManagedAgentsAgentToolset20260401Params` builder. Either tool should have `enabled` set to true only when the job as described needs the web, and a general-purpose or open-ended job does not meet that test. The contractor leaves both off and tells the office manager how to switch them on if a web-dependent task is defined later.